**Q: Sonnet versions for the SDK browser toolset: any gaps by platform?**

There is one gap: Claude Sonnet 5.6 isn't listed for Amazon Bedrock. It is listed everywhere else that the browser and computer use toolsets of the Python and TypeScript SDKs are offered, namely the Claude API, Claude Platform on AWS, both Claude Models on Google Cloud offerings (Anthropic managed and Google managed) and both Microsoft Foundry hostings (Anthropic and Azure).

Claude Sonnet 5.5 and Claude Sonnet 5 have no gaps. They're supported on all of those platforms and on Amazon Bedrock too, so a Bedrock browser agent that needs a Sonnet model can use either one. All of this support is in beta through the Messages API.